A script that pages through every workspace, channel and Bundle without a single failed request still hasn't seen all of Claude's settings and access in Slack. Certain attachments of Bundles (named sets of access such as connectors and repositories) never appear, nor do some Bundles, some channels and some Enterprise Grid workspaces. For channels shared across Grid workspaces, the returned values may not match Claude's behavior. These are the known gaps of an audit through the Claude Tag API, which is in beta for Claude Enterprise organizations only, and they are why an audit includes a check in claude.ai.